Adding a breakout to anthropics/agent-sdk-workshop, the workshop repo for the Python Claude Agent SDK, is a six-step procedure. A breakout is an exercise where attendees assemble pre-built tools and sub-agents into an agent.

1. Copy `extend/_template/` to `02-breakouts/your-name/`.
2. Write mock data JSON that matches the shapes in `freeform/data/README.md`.
3. Fill in `config.py` with a starting `TOOL_CATEGORIES`, `SUBAGENTS` and `SYSTEM_PROMPT`.
4. Design an edge case, a scenario where the obvious move is wrong.
5. Write the README with scenario, test prompts and "what to tinker with".
6. Add the breakout to the table in `02-breakouts/README.md`.